The greeting demo works, and now a developer at a veterinary supply shop wants Claude to reach her actual stock-lookup server in place of the toy. She keeps the stack from the MCP tunnels quickstart (Claude Platform, research preview) and makes three changes.

First, she adds her MCP server to `docker-compose.yaml`. Running it on the same Docker network is the alternative. Second, she gives it a route in `config/mcp-proxy.yaml`, the tunnel proxy's config, where each entry maps a subdomain to a server address. The name `stock`, its host and its port here are her own:

```yaml
routes:
  echo: http://hello-mcp:9000
  stock: http://stock-mcp:9000
```

Third, after editing the routes, she restarts the proxy:

```bash
docker compose restart mcp-proxy
```